**Claude Data defaults compared: Team and Enterprise plans**

Certified queries and live sharing are two features of Claude Data. Certified queries are the official queries that a data team has approved and certified, and live sharing shows a dashboard's viewers results from the connections of the person who shared it. Team and Enterprise plans both include the two features, but the default settings differ.

| | Team | Enterprise |
|---|---|---|
| Certified queries | On by default | On by default on January 6, 2027, for most organizations |
| Live sharing | On by default | Off by default, but kept on where it was turned on during the beta |
| Platforms | Web, desktop, and mobile | Web, desktop, and mobile |
| Data connector, such as a warehouse or CRM | Needed | Needed |

The Team column carries no date and no exception: certified queries and live sharing are both on by default.

Each Enterprise default has a qualification. The January 6, 2027 date for certified queries applies to most Enterprise organizations, which is Anthropic's wording in the Claude changelog, and it concerns certified queries only. Live sharing stays off by default on Enterprise plans. An organization that turned live sharing on during the beta keeps it on.

Platform support and the connector requirement are the same for both plans. Whichever plan an organization has, the features are available on web, desktop, and mobile, and they depend on a data connector such as a warehouse or CRM.